**An extra name appears after the first API change to a Slack channel**

Suppose a person adds Claude to a Slack channel, stores no settings, and attaches no Bundle. You then change the channel's `model` with the Claude Tag API (beta, Claude Enterprise only). The Activity Feed's `ccr_agent_updated` event can list a second name beside `default_model` in `updated_fields`. The same happens for channels set up without settings by Claude's first use or by the API, and for a workspace in which Claude was never used, except one that connecting its Enterprise Grid set up. That extra name is `is_virtual`, and it corresponds to no setting.